The return value of `client.organization.plugins.list()` in the Anthropic Python SDK can be iterated directly, and iteration requests further pages as they are needed. The method belongs to the Plugins API, which is limited to Claude Enterprise organizations and requires an Enterprise Admin API key with the `read:plugins` scope. Here `owner_type="organization"` excludes plugins in members' personal marketplaces:

```python
client = anthropic.Anthropic()

plugins = client.organization.plugins.list(owner_type="organization", limit=20)

for plugin in plugins:
    print(f"{plugin.id}: {plugin.name}")
```